**How a session reaches a container on your own server**

A systems administrator at a university lab has a spare Linux server with Docker. She asks how a Managed Agents session would end up running on it, and whether one container handles everything.

The two Docker demos in anthropics/claude-quickstarts, `docker/` and `docker-memory/` under `managed-agents/self-hosted-sandboxes/`, share one shape. A self-hosted environment acts as a work queue. Her server runs a poller from the `ant` CLI against that queue, authenticating with the environment key:

```sh
ant beta:worker poll --on-work on-work.sh
```

When the poller claims a session, the `on-work.sh` script starts a Docker container for it. Each claimed session gets its own container, and that container is short-lived. No single long-running container is shared among the sessions.